**Budgeting for a fan-out of up to 1,000 agents**

When estimating costs for self-hosted Claude Managed Agents 0.20.0, allow for one workflow run starting as many as 1,000 agents. Such a run doesn't always follow a user's request, because some agents can launch one unprompted. There are two responses: put a cap on what each run spends, or disable dynamic workflows by setting `workflows.enabled` to `false`. The agents able to launch runs unasked are those with `multiagent` type `multiagent_20261001`.